A general counsel at a public company asks to put an enormous contract archive, about 50,000 documents, into a single online grid with 30 columns plus columns for the source text. She assumes the spreadsheet will simply grow to fit.

Google Sheets has a limit of 10 million cells. The tabular-review skill in the corporate-legal plugin of Anthropic's claude-for-legal repository lists this among its Sheets-specific gotchas and says a legal review won't normally reach it. It gives a job of her size as the exception: if someone tries to grid 50,000 documents with 30 columns plus source columns, the skill's Google Sheets spec tells Claude to warn them. She should expect that warning about the cell ceiling for a request this large.